**Does the order of my catch blocks matter with Claude SDK exceptions? We have Python, TypeScript, and C# services.**

It does in all three. Each error code (the value in `error.details.error_code`) has its own exception class, and catching a class catches its subclasses too. Put the narrow one ahead of the broad one. In Python:

```python
try:
    send_request()  # your Claude API call
except anthropic.EnforcedSpendLimitReachedError:
    ...  # spend cap reached
except anthropic.RateLimitError:
    ...  # other 429s
```

Reverse those, and `RateLimitError` swallows the spend-cap error. TypeScript has the same pair: handle `Anthropic.EnforcedSpendLimitReachedError` before `Anthropic.RateLimitError`. In C#, `Anthropic.Models.AnthropicEnforcedSpendLimitReachedException` goes above `AnthropicRateLimitException`, since the latter also catches it.